**Worked example: a first raw Messages API request to `claude-opus-5-6` from the terminal**

Priya has been using the `ant` CLI, Claude Platform's command-line tool, and has already signed in with `ant auth login`. She now wants to see the unprocessed HTTP response from the Messages API, so she turns to `curl`.

*Step 1: find out who the CLI is logged in as.*

```bash
ant auth status
```

The command reports the organization and the workspace of her login, and she checks both against the ones she intends to use. She also reads the output for a warning. An environment variable can override the CLI's login, and `ant auth status` says so when that is the case. No warning appears, so she continues.

*Step 2: send the request.*

```bash
curl https://api.anthropic.com/v1/messages \
  -H "Authorization: Bearer $(ant auth print-credentials --access-token)" \
  -H "anthropic-version: 2026-10-21" \
  -H "content-type: application/json" \
  -d '{
    "model": "claude-opus-5-6",
    "max_tokens": 256,
    "messages": [{"role": "user", "content": "hi"}]
  }'
```

*What happened.* The `$(...)` form is shell command substitution: the shell runs the inner command and puts its output in that spot. Here the inner command, `ant auth print-credentials --access-token`, printed the access token of the active profile, and the shell placed it after `Bearer` in the `Authorization` header. Priya never had to copy the token by hand.

The remaining headers set the API version to `2026-10-21` and declare a JSON body. The body asks `claude-opus-5-6` for at most 256 tokens in reply to the single user message "hi".